An expense-tracking service checks at startup whether its Claude model can read receipt photos. The check reaches straight through a chain of attributes on the model's record, and a reviewer asks what happens if the feature information is missing altogether.

The reviewer has a point. In the Anthropic Python SDK, the `capabilities` field on a model object from the Claude Models API is either a typed object or `None`. Code therefore guards it first, then follows the path to the capability it needs and reads `.supported` at the leaf, meaning the last level of that path. For vision on Claude Opus 4.8, using the SDK client `client`:

```python
m = client.models.retrieve("claude-opus-4-8")
if caps := m.capabilities:
    can_read_receipts = caps.image_input.supported
```

The `if caps := m.capabilities:` line skips the lookup when the field is `None`. The answer itself is in `.supported`, one level below `image_input`.